`session_livestream_config` is the resource name in the two Zoom Events OAuth scopes that cover a session's livestream configuration. The granular scopes reference of the partner-built Zoom plugin, in Anthropic's knowledge-work-plugins GitHub repository, pairs "Get session livestream configuration" with the read scope and "Update session livestream configuration" with the update scope. Both are listed with and without `:admin`:

```
zoom_events:read:session_livestream_config
zoom_events:read:session_livestream_config:admin
zoom_events:update:session_livestream_config
zoom_events:update:session_livestream_config:admin
```